Samuel looks after an older inventory system with firm house style, and he does not want an assistant building a feature before he agrees. Phase 5, Implementation, of the `/feature-dev` command in the Feature Development Plugin (anthropics/claude-plugins-official) carries the warning "DO NOT START WITHOUT USER APPROVAL", and its first action is to wait for explicit approval from the user.

Once Samuel approves, the command tells Claude to read all relevant files identified in previous phases and implement the feature following the chosen architecture. Claude is to follow codebase conventions strictly, which covers Samuel's concern about style, and to write clean, well-documented code. It also updates its todos as the work progresses.